Priya runs operations at a tutoring company and asks her contractor to "look up each Zoom session and get notified when things happen in it." The contractor replies that the request could mean several different builds, and she wants to know why.

The ambiguity is covered by the Zoom plugin, a partner-built Claude plugin in the GitHub repository anthropics/knowledge-work-plugins. Its general skill contains a use-case guide titled "Retrieve Meeting Details and Subscribe to Events". The guide shows the ways to retrieve meeting details and subscribe to events, and it notes that "subscribe to events" has multiple meanings in Zoom, each requiring a different combination of the plugin's skills. Backend processing points to `zoom-rest-api` → `webhooks`, for example, while in-meeting UI updates point to `zoom-rest-api` → `zoom-meeting-sdk`. Priya and her contractor therefore start by deciding which kind of event she actually needs.